**Q: Our Azure subscription has Legacy ZDR for Claude in Microsoft Foundry. I figured that means any Claude model we deploy runs with zero retention. Then a colleague mentioned "Covered Models." What's the catch?**

Covered Models are a group of Claude models with their own retention rule: they require 30-day data retention unless you qualify to use them with zero data retention.

Having legacy zero data retention (Legacy ZDR) on your Azure subscription doesn't answer whether you qualify. Ask your Anthropic account team about that directly, even with Legacy ZDR already enabled.

If you plan to use these models on Foundry with 30-day retention, the instructions are in the support article "Data retention practices for Covered Models" on support.claude.com.